No functionality is lost when a streamed MP3 chunk fails to decode in the ElevenLabs and Claude voice assistant, according to the ElevenLabs <> Claude cookbook in Anthropic's claude-cookbooks repository. The cookbook says that audio keeps playing normally and the WebSocket connection stays stable, with any pops or clicks usually imperceptible or minor. Those sounds come from brief gaps that skipped chunks may leave. A try-except pattern in the audio decoding logic of `stream_voice_assistant_websocket.py` does the skipping and prevents errors from appearing in the console.